**A short reference for a staff trainer**

Next week Amara has to brief new hires at a public library on using AI at the help desk. Colleagues keep asking her why the same tool shines on one request and stumbles on another, and she wants something compact that she can consult again between sessions.

The Claude Academy tutorial "The 4 Properties of AI" suits that need. It offers a full overview of the 4 properties of AI, and it works as a quick reference for understanding the things that make AI capable in some situations and limited in others. That contrast is exactly what her colleagues ask about. Amara can read it once while preparing and return to it when a question comes up. It sits in the "Capabilities and limitations" part of Claude Academy's "How AI works" collection.